A podcast producer records interviews in Zoom's cloud and writes a nightly script to copy them to her editing machine. She passes each link straight to a command-line downloader, and the recordings never arrive.

Two things are missing from her command. The `build-zoom-rest-api-app` skill in the Zoom plugin (anthropics/knowledge-work-plugins) warns that the `download_url` values Zoom returns for recordings require Bearer token authentication and may redirect, so redirects must always be followed. Its example handles both:

```bash
curl -L -H "Authorization: Bearer ACCESS_TOKEN" "https://zoom.us/rec/download/..."
```

The `-H` option sends the OAuth access token in the `Authorization` header, and `-L` makes curl follow any redirect. For automating the job, the skill includes `examples/recording-pipeline.md`, which downloads recordings via webhooks plus the API.